**I ran `composer update` but my Anthropic PHP SDK didn't reach 1.0.0**

I'm trying to get onto Claude API version `2026-10-21`. I thought updating dependencies would be enough. What am I missing?

**Answer:** On its own, `composer update` stays inside the version constraint that your project already has, so it won't move you past that limit. Require the package instead:

```bash
composer require "anthropic-ai/sdk"
```

That command upgrades `anthropic-ai/sdk` to 1.0.0, the first PHP SDK version that uses Claude API version `2026-10-21`. Once it is installed, update your code for the breaking changes that affect you and for anything the new SDK version needs. Test against `2026-10-21`, and release the package upgrade together with those fixes.